When `the CA that you supply is not usable` fails setup for a Claude Enterprise MCP tunnel and you need a new certificate authority (CA), the path depends on the case:

* **Your CA can't issue a server certificate for its full 90 days:** Follow the procedure to replace your own CA. If that CA is the one in use, revoke nothing at this point.
* **Any other case:** Add the new CA to the tunnel before you supply it.

A first install repeats the **Your own CA** part of the Helm or Docker Compose certificate setup with the new CA.